At the start of a shift, a manager who oversees in-store product demos would like to be coaching a new hire. Instead she is holding a highlighter and a paper list, checking off supplies and compliance items for 20 to 30 minutes.

Advantage Solutions, the retail solutions provider that employs such event managers, was building a replacement at the time of Anthropic's case study. The tool, built in part using Claude Code, lets the event manager take a photo of the cart setup and get a verified compliance check in minutes. It was the company's biggest workforce operations build.

Advantage projected that, across its network, the automation would redirect over 70,000 labor hours a year to teammate training and floor presence. That figure was an estimate the company said it was on track to reach. Chief AI Officer Bethany Miles said, "It's giving us more meaningful work."